Every month Femi, a finance analyst, reconciles his company's AI spending in a homemade spreadsheet with columns for chat, coding, and agentic tasks. The columns never add up to the total, and he suspects that the Office add-ins and the Slack assistant are involved.

He is looking in the right place. On Claude Enterprise, four further surfaces draw on the organization's usage: Claude for M365 (the Excel, PowerPoint, Word, and Outlook add-ins), Claude Design (beta), Claude in Chrome, and Claude Tag, which is Claude in Slack and is also in beta.

Femi doesn't need to estimate their share. These surfaces appear as separate products in Analytics, in the spend export, and in the Analytics API. Building his reconciliation from the spend export, with a line for each of those products beside chat, Claude Code, and Claude Cowork, accounts for them directly.